Writing `"success"` or `"error"` as the `status` of a `tool_result` block gets the whole request rejected before Claude is called. Async tools in the Claude Messages API recognize exactly three strings there: `"running"`, `"completed"` and `"failed"`. Any other value leads to a 400 error whose message contains `Input should be 'running', 'completed' or 'failed'`.